# Idle Compaction and Context in Claude Code 2.1.299

Claude Code is Anthropic's agentic coding tool for the terminal and IDE. Several additions in version 2.1.299 concern how much material a conversation carries.

The main one is idle compaction, added in the terminal. A conversation's prompt cache lasts one hour. When a conversation holds 200K tokens or more and has been left idle for about 54 minutes, Claude Code compacts it before that cache expires. The purpose is to keep the next message from reprocessing the entire conversation.

Two controls govern the feature, and both need v2.1.290 or later. The environment variable `CLAUDE_CODE_IDLE_COMPACT_MIN_TOKENS` changes the 200K-token minimum. To switch idle compaction off altogether, put this in settings.json:

```json
{
  "idleCompaction": false
}
```

A second addition changes what happens when a file is mentioned with `@` in a prompt. With the `CLAUDE_CODE_DISABLE_FILE_MENTIONS` environment variable, Claude is given the paths of the mentioned files instead of their contents, and it can read them with its file tools.

The same release also extended the `/usage` command with new warnings. They cover four things: max effort, workflows, always-on context and large tool results.